Many reactions, many replies in a thread and a channel with a large membership are the signals that mark a Slack message as newsletter material. An email qualifies when it comes from an executive and discusses a company-wide announcement. Claude is told to look for both, where it has access to those tools, by company-newsletter.md, a guide in the internal-comms skill of the anthropics/skills GitHub repository maintained by Anthropic.